Charges meant for a linked customer can end up on your own bill even though you supplied that customer's access token. In Claude Platform Linked billing (beta), this can happen when the token is provided through `ANTHROPIC_AUTH_TOKEN` to an Anthropic SDK client, or when the `ant` CLI is used, while an API key is also set in the environment: those clients send the key instead. Prevent it by unsetting `ANTHROPIC_API_KEY` everywhere a customer's token is in use.